`include_default=true` is the setting that makes the List Workspaces endpoint on Claude Platform return the organization's default workspace. The default workspace is the one every organization has, which cannot be renamed, archived, or deleted. Pass this on the request:

```
include_default=true
```

Without it, List Workspaces leaves the default workspace out of its results.